The Claude Cookbook "Tool evaluation" notebook (Python, published September 10, 2025, with its model set to `claude-sonnet-4-6`) includes a sample run that tested a `calculator` tool whose descriptions were left empty:

```python
calculator_tool = {
    "name": "calculator",
    "description": "",  # An unhelpful tool description.
    "input_schema": {
        "type": "object",
        "properties": {
            "expression": {
                "type": "string",
                "description": "",  # An unhelpful schema description.
            }
        },
        "required": ["expression"],
    },
}
```

Across 8 tasks the agent reached 7/8 accuracy, or 87.5%. Tasks lasted 22.73s on average and used 7.75 tool calls on average, for 62 tool calls in total.